The Planday integration for Claude (early access) has five shift-related tools among its 12. They are `list_shifts`, `create_draft_shift`, `assign_shift`, `publish_draft_shifts` and `approve_shift_swap`. The integration connects Claude to a user's Planday account, and its scheduling capability covers viewing, creating, assigning and publishing shifts by department, employee or date.